To find what Claude fetched in a Messages API response, look for two consecutive content blocks. The request comes first: a `server_tool_use` block with name `web_fetch` and the address in `input.url`. The answer comes next, linked by a `tool_use_id` equal to the request's `id`. Inside it, a `web_fetch_result` gives the `url`, the `retrieved_at` timestamp, and a `document` in `content` with `source`, `title` and `citations`. That second block has the type `web_fetch_tool_result`.